Trying interleaved thinking (thinking between tool calls) with manual extended thinking from a terminal takes a request body and a beta header. The body lists `model`, `max_tokens`, `thinking` with `type: enabled` and `budget_tokens`, `tools` and `messages`, and can be written as YAML in a heredoc. For the header, which is deprecated on Claude Sonnet 4.6 but works, the Claude API's `ant` CLI uses `ant beta:messages create --beta interleaved-thinking-2025-05-14`:

```bash
ant beta:messages create --beta interleaved-thinking-2025-05-14 <<'YAML'
model: claude-sonnet-4-6
max_tokens: 16000
thinking:
  type: enabled
  budget_tokens: 10000
tools:
  - name: database_query
    description: Query the product database.
    input_schema:
      type: object
      properties:
        query:
          type: string
          description: The database query.
      required:
        - query
messages:
  - role: user
    content: "What does product A cost?"
YAML
```